**Q: Total beginner here. I added Windsor.ai for Search Ads to Claude, but none of my ad accounts are hooked up yet. Does the plugin help with that part?**

It does, through a skill called `search-ads-get-started`. That skill's purpose is to set up Windsor.ai for Search Ads and get you to a first answer. It handles signing in to the Windsor.ai search ads MCP server, and it handles connecting your Google Ads, Microsoft Ads (Bing Ads) or Yahoo! JAPAN Ads accounts. Reconnecting is covered as well, so the same skill applies later if one of those accounts needs to be connected again.